After a merger, a hotel-booking company has three engineering groups on three clouds: one on AWS, one on Google Cloud, and one on Microsoft's cloud. Its architect wants a single model behind every group's itinerary planner and worries that somebody will be left out.

Claude Fable 5.2 (`claude-fable-5-2`) covers all three groups. When it launched on November 9, 2026, it was available on six platforms:

- the Claude API
- Amazon Bedrock (`bedrock-runtime`)
- Claude Platform on AWS
- Claude Models on Google Cloud (Anthropic managed)
- Claude Models on Google Cloud (Google managed)
- Claude in Microsoft Foundry

The AWS group could therefore choose between Amazon Bedrock and Claude Platform on AWS. The Google Cloud group could choose between the Anthropic-managed and Google-managed offerings, and the Microsoft group had Claude in Microsoft Foundry.